Consider a support bot on Claude Fable 5.1 that, once a chat grows long, swaps the early messages for a paragraph its own code wrote and resends the last three turns with their thinking blocks. Those blocks came after messages that are no longer in the request, so they are not valid any more. The test they fail is the prefix check of preserved thinking. It applies everywhere that check runs, including in applications that never call the Claude API's on-demand compaction.